**Runbook: usage monitoring on Claude Models on Google Cloud (Anthropic managed)**

**Set up access.** Send reporting calls to the organization-level base URL with Google Cloud credentials; Admin API keys don't work on this platform. The Usage and Cost Analytics API (beta) checks one permission per endpoint: `usageAnalytics.list` for `/v1/organizations/analytics/usage` and `costAnalytics.list` for `/v1/organizations/analytics/cost`. `roles/claude.admin` is the only predefined role that grants them.

**Know which legacy report exists.** The platform offers `GET /v1/organizations/usage_report/messages` and has no legacy `cost_report`.

**When someone asks for today's tokens.** Call `usage_report/messages` with `bucket_width=1h` or `1m`. Expect a delay of about 30 minutes, and expect a bucket to show up only once it has ended. Avoid `1d` for this purpose, since daily buckets stop at the last UTC midnight.

**When someone asks for today's dollars.** Call `/analytics/cost` and report the figure as complete only up to its `data_refreshed_at`. No other report has same-day dollars: even where the legacy `cost_report` exists, it is daily and ends at the last UTC midnight.

**When scheduling a monitor.** Poll the legacy usage report about once a minute, not more often. Within a single poll, fetching the following pages through `next_page` while `has_more` is true can run faster.

**When analytics totals look short.** Check that all pages were read. With curl, repeat the same parameters and add `page=<next_page>` for as long as `has_more` is true. The SDKs and `ant` page automatically; in PHP that happens through `pagingEachItem()`, and in Ruby through `auto_paging_each`.